**Worked example: investigating a slow service on Render**

A developer notices that a web service on Render has become slow. She has connected her AI app to Render's official MCP server, which Render hosts at https://mcp.render.com/mcp and which offers its functions as named tools. She connected over OAuth, although a Render API key would also have worked.

Her first request is "Show me the recent deploys." Inspecting deploys is one of the server's abilities, and the tools for it are `list_deploys` and `get_deploy`. She wants to know whether a deploy went out around the time the slowdown began.

Next she asks how the service has been performing. The server can analyze performance metrics, and `get_metrics` is the matching tool. For more detail she asks for logs, which the server can stream; its log tools are `list_logs` and `list_log_label_values`.

Suppose the logs point toward the database. She asks for a SQL query against her Render Postgres database, and the server's tool list includes `query_render_postgres` for this. A limit applies here: only read-only SQL can be run. A query that counts the rows in a table fits within that limit, and a statement that changes or removes rows does not.

Once she has a fix ready, she asks for a new deploy, which corresponds to `trigger_deploy`. She then returns to `get_deploy` and `get_metrics` to see whether the service has recovered.